The tool list of the Zip plugin for Claude, shown in its Claude Marketplace listing, includes lookups for company settings and configuration in the Zip procurement platform. These are `get_department`, `get_location`, `get_gl_account`, `get_category`, `get_expense_category`, `get_currency`, `get_item_account`, `get_permission_group`, `get_field`, `get_options_for_field`, `get_lookup`, `get_lookup_option` and `get_context_library`. The `gl` in `get_gl_account` refers to GL (general ledger) accounts.